**Lights first, pondering never: a smart-home assistant**

When someone says "dim the hallway and lock the back door," a smart-home app should start calling its device tools at once. The app runs on Claude Sonnet 5.5, and its developer tries `thinking: {"type": "disabled"}` to skip the reasoning that comes before a response. The Claude API rejects that value on this model.

Claude Sonnet 5.5 turns off up-front thinking through a different type, `between_tools`, which must be used at `high` effort or below:

```json
{
  "thinking": {"type": "between_tools"},
  "output_config": {"effort": "low"}
}
```

In this mode, Claude Sonnet 5.5 does not think before responding. One detail affects the app's parsing code: the short updates that the model writes between tool calls arrive as thinking blocks. The developer should expect such blocks in responses even though up-front thinking is off.